**When Claude Tag events disagree with a Bundle's contents**

An Activity Feed event for a credential or domain entry that was never stored, a plugin request with no event, and a repository event that lists no repository changes can share one cause. Each can follow a request to change a Claude Tag Bundle that returned `503`. Developers on the Claude Tag API, a beta limited to Claude Enterprise organizations, should settle the question by reading the Bundle itself after that status code: its repository lists, plugin list, credential list, or domain entries.